A record label is cleaning up metadata for thousands of tracks. Its catalog agent can now spread the job over many agents working in the background, and the finance lead asks what keeps the spending in check.

In Claude Managed Agents (beta), that background fan-out is a workflow run, possible once dynamic workflows are on (`"workflows": {"type": "enabled"}` on the `multiagent_20261001` type). Every agent in a run uses tokens, and the agent itself decides whether to start one. For that reason a session should have a budget set whenever workflows are on.

Mind the unit: the budget's amount is in cents, so "500" is $5, and $50 is written "5000". The `system` prompt helps too, by keeping runs to the tasks that need them and never saying "always use a workflow run". To switch runs off, write `workflows: {"type": "disabled"}`.